**A second `thread_not_found` after replaying**

`thread_not_found` on a message thread (beta, Claude Messages API) normally calls for a replay: a new create request carrying the full conversation. When the continue request right after that replay fails with the same code, the API may be unable to store this particular conversation, a very large one for example. The remedy is to send the conversation without the `thread` field, as an ordinary `POST /v1/messages` request with the whole history, `system` and `tools`.